A newly hired chief information officer at a retail chain asks who is responsible for keeping Claude spending in check. Staff use Claude in their daily work, and the engineering team has also built it into the company's shopping app.

According to Anthropic's August 2026 guide to cost visibility and control in Claude, the available controls depend on how Claude is run. When Claude runs as a product for employees, the controls sit with the admin. When it runs as an API behind the company's applications, they sit with the engineers who build on it.

The retail chain has both setups, which Anthropic says is true of most large customers. The officer therefore needs two conversations: one with the admin about employee usage, and one with the engineers about the app.